`qodo-manage-standards` is a skill in Qodo Standards, a plugin in the Claude marketplace. It discovers, configures and manages Qodo Review Standards, and it does so using managed tools through MCP or the CLI. Among the uses given in its description are setting up a skills/plugin repository for reviews and mapping review skills to target repositories.